A finance director is preparing notes for the people who oversee the company's reporting. Two control problems in treasury seem too important to leave unmentioned, though they fall short of the most serious kind. She looks for the category that fits.

In the `sox-testing` skill of the finance plugin in Anthropic's knowledge-work-plugins repository, that category is Significant Deficiency. The skill defines it as "A deficiency (or combination) that is less severe than a material weakness but important enough to merit attention by those responsible for oversight." The words "or combination" matter to her, because the definition covers several deficiencies taken together as well as a single one.

Claude is told to use this definition in step 6, Document Control Assessment, when classifying identified deficiencies. The skill assists with SOX compliance workflows and offers no audit or legal advice, so qualified financial professionals should review the assessment.